**Q: We're adding Go and Rust services next to our Java one. Does the way we order exception handlers for Claude calls carry over?**

It doesn't carry over to those two languages. For Anthropic SDK calls in Python, TypeScript, Ruby, Java, C# and PHP, handlers form a chain that runs from the most specific subclass first to the base class last. Your Java service should already look like `catch (NotFoundException) ... catch (RateLimitException) ... catch (AnthropicServiceException)`.

The Go and Rust SDKs are the two exceptions to that chain shape. In Go, all non-2xx responses arrive as a single `*anthropic.Error`, which you unwrap with `errors.As` before switching on `StatusCode`. Rust has its own error-handling approach too, so follow the Rust SDK's guidance there. Any later service in Python, TypeScript, Ruby, C# or PHP can reuse the specific-to-base ordering with that SDK's class names.